A `tool_name` value of `"mcp_tool"` in Claude Code telemetry is a redaction applied to user-configured MCP (Model Context Protocol) servers. It appears on `tool_result` and `tool_decision` events, which also leave out argument content in this mode. What survives is `mcp_server_scope` on the first event and `tool_source` on the second. Calls to Claude Desktop's in-process servers, in sessions that Claude Desktop owns, additionally retain `mcp_server_name` and `mcp_tool_name` within `tool_parameters` on both events. This reduced output is what Claude Code exports when the environment lacks `OTEL_LOG_TOOL_DETAILS`.